**Q: I wrote a deploy skill for Claude Code, and I'm nervous that Claude might run it on its own. Can I stop that?**

Yes. Make it user-only by adding this setting to the skill's frontmatter:

```yaml
disable-model-invocation: true
```

By default, Claude sees skill descriptions and can load a skill automatically when it matches your task. With this setting, nothing from the skill loads, not even its description, until you invoke it yourself with `/deploy`. It costs zero context until that moment.

This is the recommended setup for skills with side effects, and a deployment is a clear case. It ensures that the skill runs only when you name it, and it saves context as well.